A warehouse automation agent gains and loses tools as it moves between tasks. Its developer maintains a hand-written ledger of those changes in order to replay them each time old messages are summarized.

The Claude API can carry them itself. When an on-demand compaction request (beta `compact-2026-09-04`) also sends the `inline-tools-2026-09-15` beta header, the returned `compaction` block has a `tool_changes` field recording the net tool changes of the summarized messages. Return the block unmodified, and send `inline-tools-2026-09-15` along with the compaction header on every request that includes it. The tool changes then persist by themselves, and none should be re-declared.

Check for the field before dropping the ledger. A block with no `tool_changes` brings no tool changes along, so they must be declared again in a `role: "system"` message directly after the new `user` turn of the first request adopting the block.